Code that already builds standard Messages API parameters can reuse them for batch processing. Each set of parameters goes under a `params` key, a `custom_id` identifier is added beside it, and the resulting objects are collected into an array. In the Anthropic Python SDK, that array is passed as `requests` to the `create` method under `client.messages.batches`.

```python
from anthropic import Anthropic

client = Anthropic()

reviews = ["Great battery life.", "The screen scratches easily."]

client.messages.batches.create(
    requests=[
        {
            "custom_id": f"review-{i}",
            "params": {
                "model": "claude-opus-5-6",
                "max_tokens": 1024,
                "messages": [{"role": "user", "content": f"Summarize: {text}"}],
            },
        }
        for i, text in enumerate(reviews)
    ]
)
```